# Annotated exchange: a failed write and the call behind it

This walk-through follows one turn of a coding assistant built on the Claude API with two custom tools, `write_file` and `run_tests`.

**Claude's turn.** The assistant message contains two `tool_use` blocks, which are Claude's requests to run tools: `toolu_01` calls `write_file` and `toolu_02` calls `run_tests`.

*Note 1.* The application runs these one after the other. The write has a side effect, both tools touch the same files, and the tests are meaningful only after the write. Side effects, shared state and ordering requirements are the signs that sequential execution might suit a batch better than concurrent execution.

**Execution.** The write fails, and the application chooses not to run the tests.

**The reply.** The next user message holds a `tool_result` for `toolu_01` that reports the failure, and this block for the call that never ran:

```json
{
  "type": "tool_result",
  "tool_use_id": "toolu_02",
  "is_error": true,
  "content": "Not executed: the preceding write_file call failed."
}
```

*Note 2.* Skipping a call doesn't excuse the application from answering it. The skipped call gets `is_error: true` and a brief explanation, so Claude receives a result for each request it made.

*Note 3.* Both results sit in the same user message, each linked to its call by `tool_use_id`. That would be equally true had the calls run concurrently and both succeeded.

*Note 4.* With these custom tools, stopping early and wording the explanation were the developer's choices. The computer use tool and the browser use tool leave no such freedom. For a batch action, meaning several of their member tool calls in one turn, the calls run sequentially in the order they appear, execution stops at the first failure, and each tool defines the exact text to return for skipped calls.